**`disableConnectorSignInInApp`**

`disableConnectorSignInInApp` is a Boolean Claude Desktop policy key for Team and Enterprise administrators, default false, that requires Claude Desktop 2.26454.0 or later. When it is true, a connector sign-in started in Claude Desktop finishes in the browser. When it is false, the app can finish the sign-in itself. A misspelled value counts as true. The key doesn't cover a sign-in that a local Code session or Cowork task runs for its own MCP server. Quit and reopen Claude Desktop after changing it, and add the key by hand if the policy template doesn't list it.